**Tool argument came out as `CA"}`**

*I overwrite my `args` variable on each tool event from the Claude Messages API, assuming the newest one is the most complete. It isn't.*

Each event carries only the next slice of a JSON string, so append instead of replacing. A fragment looks like this:

```json
{"type":"content_block_delta","index":1,"delta":{"type":"input_json_delta","partial_json":" Francisc"}}
```

Slices can be empty or cut a word in half: `" Francisc"` is followed by `"o,"`. Keep one buffer for each block `index`, join the `partial_json` strings in arrival order, and preserve their leading spaces. The joined result is the whole input, such as `{"location": "San Francisco, CA"}`. Parse it when `content_block_stop` arrives for that index; the final `tool_use.input` is always an object.